**Picking up an unfamiliar skill or subject**

A cook who wants to make Pasta Carbonara, a developer facing a new Python library, a reader curious about Uruguay's history in the 20th century, and a beginner trying to ride a pogo stick share one goal: learning something they don't yet know. Each of them can ask Claude, from Anthropic, to teach it.